**Q: Both "statute of limitations" and "laches" sound like "you sued too late" to me. How does the claude-for-legal claim-chart skill break each one down?**

The element templates of the claim-chart skill, in Anthropic's claude-for-legal repository, give them different baseline elements.

The statute of limitations defense has three: the applicable limitations period for the claim; accrual of the claim on a specific date, including any discovery-rule or tolling analysis; and filing of the complaint after the period ran.

Laches, which the templates label an equitable defense, has two: unreasonable delay by the plaintiff in asserting the claim, and prejudice to the defendant caused by that delay. Prejudice therefore appears in the laches baseline but not in the limitations baseline. Both lists yield to the controlling pattern instruction or statute.